# One API, two vocabularies: how Skill objects are described

An Agent Skill is a folder of instructions, scripts and resources that extends Claude, and the Skills API is the part of the Claude API that stores and manages such folders. It answers in one of two shapes. A request carrying `anthropic-beta: skills-2025-10-02` gets the beta shape, and a request without that header gets the current one. The API is out of beta, so the header is not required, but requests that include it are still served and migrating is optional.

**Labels.** The beta names a Skill with `display_title`, which is limited to 64 characters and must be unique in the workspace. The current field, `display_name`, allows 255 characters and permits duplicates. If it is omitted, it is derived from the `name` in `SKILL.md`.

**Newest version.** The beta's `latest_version` holds an epoch-microsecond string such as `"1759178010641129"`. Its replacement, `latest_version_id`, holds a version ID such as `"skver_01AbCdEfGhIjKlMnOpQrStUv"`.

**Origin.** The `source` field changes type. With the header it is the string `"custom"` or `"anthropic"`. Without the header it is an object such as `{"type": "custom"}`, and the example catalog value is `"anthropic_example"`.

**Layout.** Beta uploads must be wrapped in a top-level directory matching the Skill `name`, and beta version objects report a `directory` that always equals that name. Current uploads may place `SKILL.md` at the root, and current version objects have no `directory` field. The stored paths do not depend on which layout was uploaded.

**Types.** The beta defines a response type for each operation, including `CreateSkillResponse` and `GetSkillResponse`. The current API has four: `Skill`, `SkillVersion`, `DeletedSkill` and `DeletedSkillVersion`.